`ant auth login` is a command of the `ant` CLI and one of two ways to fix a 401 `authentication_error` from the Claude API. After running it, leave the SDK client constructor empty, passing no arguments to it.

```bash
ant auth login
```

The alternative is to set the `ANTHROPIC_API_KEY` environment variable. Retrying the failed call unchanged is not a fix, because a 401 is not retryable.